The AWS Context plugin, made by Amazon Web Services, has a Claude marketplace listing that names three things it does. It retrieves from the organization's agent context graph, it corrects or extends that same graph, and it records sessions. The listing puts this as "retrieve from your agent context graph, correct or extend it, and record sessions."